**Q: Got a couple of tokens saved. How do I tell which is the Linear key for Claude Tag?**

Check the prefix. The Linear personal API key that the Claude Tag Linear connector uses starts with `lin_api_`. That value goes into the field called Claude's API key on the connect form. The prefix only tells you that it is the right kind of key, so also confirm where it came from: it should have been created from a dedicated Linear seat for Claude rather than your own account, and scoped to the specific Linear teams that Claude is meant to write to.